**Q: After a Claude Desktop update, tool calls get blocked on our Windows PCs that lack Git whenever a hook fails. What changed?**

In third-party (3P) deployments, Claude Desktop v4.29.0 (2026-10-27) changed how a failed `PreToolUse` or `PermissionRequest` hook with `"shell": "powershell"` is treated. On PCs without Git for Windows, the failure blocks the call unless the hook sets `args` or `"onFailure": "continue"`.

If the hook was actually written for Bash, fix it in four steps:

1. Remove `shell` from the hook.
2. Add `"onFailure": "block"` to keep it blocking.
3. Install Git.
4. Reopen Claude.